An expired token, a token dated in the future, and a token meant for another receiver should all be refused by an MCP server or gateway serving self-hosted Claude Managed Agents, even when the signature verifies. Each case maps to a claim of the JWT that names the agent. Expiry is `exp`, which must be in the future. `iat` must not be in the future. The receiver's audience must match `aud`, and the issuer URL must match `iss`. The token must also carry `agent+jwt` as its header's `typ` and `agent` as its `token_use`.